Resumable Messages, a beta feature of the Claude API, supports 14 models. The Fable models are `claude-fable-5-2`, `claude-fable-5-1` and `claude-fable-5`. The Mythos models are `claude-mythos-5-2`, `claude-mythos-5-1` and `claude-mythos-5`. Four Opus models are supported: `claude-opus-5-6`, `claude-opus-5-5`, `claude-opus-5` and `claude-opus-4-8`. The Sonnet models are `claude-sonnet-5-6`, `claude-sonnet-5-5` and `claude-sonnet-5`, and the one Haiku model is `claude-haiku-5-5`.